Two analysts are joining a retail company's planning team, and Amara, who manages Google Cloud permissions, has to give them what they need to use Claude from the desktop app. The project contains several Claude workspaces, so she expects to grant access once per workspace.

The company connects Claude Desktop on 3P (the desktop app configured for third-party inference) to Claude Models on Google Cloud (Anthropic managed), the Claude API operated by Anthropic and billed through Google Cloud. Each person or service account that connects needs the `roles/claude.user` role on the Google Cloud project.

Amara grants `roles/claude.user` on the project to both analysts. One grant per person is enough, because the role applies to every workspace in the project, including workspaces other than the planning team's. If devices later connect as a service account, that account needs `roles/claude.user` on the project too.